Claude-made Home Screen widgets for iOS come with an instruction about sensitive values: Claude is told not to show passwords, bank numbers, card numbers, or government ID numbers in a widget. The instruction doesn't guarantee they never appear, because text from a connected app can still show one. These widgets, made by asking Claude in a chat, are in beta on the Pro, Max, and Ultra plans for iPhone and iPad.